`write-linkedin-post` is a skill in TechWolf's Content Studio plugin that writes or develops a LinkedIn post. Its description on the Claude plugin marketplace is emphatic about when it applies: "Use ALWAYS for LinkedIn content - writing, drafting, developing ideas into drafts, or editing." It is one of three writing skills in the plugin, alongside `write-blog-post` and `write-opinion`.